The noise floor of an eval, as used when hill-climbing a Claude-powered app (iterating on the app against a fixed eval), is the half-width of the paired-difference confidence interval on the target metric. It is calculated at the current n × R, where n is the number of cases and R is the number of reps, meaning repeated runs of each case. The input is the baseline run at the rep count it actually used.